# Worked example: one run of a React Native app on the Zoom Meeting SDK

Suppose a developer builds an Android app in React Native and follows the runtime lifecycle documented by the Zoom plugin for Claude, a partner-built plugin in the anthropics/knowledge-work-plugins GitHub repository. One run of the app could go as follows.

At launch, the app wraps its tree in `ZoomSDKProvider` and runs `initSDK`. In this example, authentication fails. The plugin's guidance for a failure of initialization or authentication is to stop and rotate the token before retrying, so the developer halts, rotates the token and then tries again.

On the retry, initialization succeeds. The user wants to enter a meeting, which is a meeting action, so the app checks `isInitialized()` first. It then calls `joinMeeting` or `startMeeting`, according to the user's choice, and the native Meeting SDK UI/session runs.

The plugin lays out the layers beneath that session as a chain. It runs from the React UI to `ZoomSDKProvider`, on to the JS wrapper `ZoomSDK.ts`, then to the native bridge `RNZoomSDK`, and finally to the native SDK. For this app the last layer is Android ZoomSDK; an iOS build would end at MobileRTC.

Afterward, the user logs out. Logout is one of the two moments at which the plugin says to call `cleanup()`, the other being app shutdown, so the app calls `cleanup()` and reaches the final step of the recommended flow.